**`ConnectTimeout` in the logs: do I relink the customer?**

*Overnight, a Linked billing token refresh died with `httpx2.ConnectTimeout`. I assumed any timeout burns the refresh token.*

Not this one, when it happens on the first request. Anthropic's Python sample for Claude Platform OAuth (beta) reads `httpx2.ConnectError` and `httpx2.ConnectTimeout` as signs that the token never left your process. It saves the original tokens back, which removes the hold flag set before sending, and re-raises. You can send the token again later.

```python
try:
    response = httpx2.post(TOKEN_URL, json=request, timeout=REQUEST_TIMEOUT)
    lost = is_lost(response)  # True for a 5xx that isn't a refusal
except (httpx2.ConnectError, httpx2.ConnectTimeout):
    save_tokens(connection_id, tokens)  # hold off
    raise
except httpx2.TransportError:
    lost = True
```

Every other `httpx2.TransportError` counts as a lost refresh, one that might have taken effect at `auth.claude.com`.